**Why a connector is off in a new Claude chat**

If a connector is inactive in a fresh Claude conversation, you may have switched it off in an earlier one. For chats that aren't in a project, switching a connector off applies to new chats too and lasts until you re-enable it. The control for both directions is the connector's toggle, reached through the chat's **+** button and listed under **Connectors** or **Plugins**.